Eight Claude models get SDK-side refusal retries on Amazon Bedrock's Messages API: Fable 5.1 and 5, Mythos 5.1 and 5, Opus 5.5 and 5, Sonnet 5.5, and Haiku 5.5. Someone moving from the Claude API should note that Claude Fable 5.2, Mythos 5.2, Opus 5.6, and Sonnet 5.6 aren't on this list. The count applies to Amazon Bedrock, not to Amazon Bedrock (bedrock-runtime). The retries come from client-side fallback, SDK middleware that is in beta.